**Finding revenue or pipeline metrics inside a Skill's files**

Revenue metrics in a domain-organized Agent Skill are described in the finance reference file, and pipeline metrics in the sales file. A Skill of this kind keeps a separate file for each domain under `reference/`, and its author can write out ready-made searches that locate a given metric:

```bash
grep -i "revenue" reference/finance.md
grep -i "pipeline" reference/sales.md
```

Such grep commands can go directly into the Skill's main file, `SKILL.md`, under a heading named "Quick search".